Whether a team calls Claude through the Claude API, Microsoft Foundry, Claude Platform on AWS, Amazon Bedrock (bedrock-runtime included), or Claude Models on Google Cloud in either its Anthropic managed or Google managed form, it finds the same status for reasoning ahead of an answer: stable. The feature is thinking. It is also eligible for zero data retention, abbreviated ZDR, although Covered Models are subject to restrictions.